**Q: I have a plain `WebFetch` deny rule in my Claude Code permissions. That also stops Claude from reading or updating artifacts, doesn't it?**

Not since Claude Code 2.1.268. From that version on, plain `WebFetch` deny and ask rules no longer apply to reads and updates made by the Artifact tool. If you want to block those operations, or gate them behind a prompt, write your deny or ask rule against one of these instead:

```text
Artifact
WebFetch(domain:claude.ai)
```

Either one works: an `Artifact` rule, or a `WebFetch` rule scoped to the `claude.ai` domain. Only the plain, unscoped `WebFetch` form stopped covering Artifact reads and updates.